**I only edited a `description`, so why the extra latency?**

*My understanding was that a JSON output schema on the Claude API gets compiled once, and only structural edits trigger it again. After I reworded one `description`, the next request was slower.*

Both parts of that understanding need correcting. With structured outputs, the API compiles a JSON output schema before Claude runs, and for a large schema this step can add latency. Any change to the schema leads to compilation, and a reworded `description` counts as a change.

Leaving the schema alone isn't a guarantee either, because compilation can happen again with the same schema. If yours is large, allow for that added latency on requests with an unchanged schema as well as after edits.